**If other modules in our repo use the code I'm migrating with the code-modernization plugin, migrating it in place could break them, correct?**

Correct. The `modernize-preflight` command's Check 6 calls these inbound dependencies: things outside `legacy/$system` (the directory with your legacy code) that depend on things inside it. Its term for them is the blast radius, because an in-place migration of a node with outside consumers breaks each of those consumers. Preflight greps the sibling manifests for references into the directory and lists the nodes they use.

Each such node needs an explicit decision before any in-place change. There are three options: keep it buildable for old and new consumers during the transition, widen the scope to include the consumers, or schedule the break.